Insider MCP is designed for enterprise use, according to the Insider One plugin listing in the Claude marketplace. The listing names three things that teams can do with it: explore data, retrieve insights and query platform objects. It says these tasks can be done "without navigating dashboards or writing custom queries."